# How a request through an MCP tunnel fails

MCP tunnels on Claude Platform let Anthropic reach an MCP server through a stack that you run. The feature is in research preview, and you have to request access before you can try it. The stack includes cloudflared, which makes the outbound connection to the tunnel edge, and a proxy, which forwards requests to your upstream MCP server.

A request crosses three layers, and it can break at any of them. Work through them in this sequence:

1. The outbound connection to the tunnel edge.
2. The inner TLS from Anthropic to your proxy.
3. Routing and IP validation between the proxy and the upstream MCP server.

One tempting test of the second layer is misleading. Running `curl https://<proxy>:8080` ends in `wrong version number`, and that result is normal. The proxy listens for plaintext WebSocket traffic, and the TLS session takes place inside the WebSocket stream, so an HTTPS client aimed at the port has nothing to negotiate with. To check that the tunnel works, send a request through a Managed Agent or the Messages API.

Third-layer problems appear in the proxy logs. The message `no route for host` has two causes: the `tunnel_domain` value differs from the domain assigned to the tunnel, or someone changed `config.yaml` and never restarted the proxy. Copy the exact domain from the tunnel detail page into `tunnel_domain` and restart:

```bash
docker compose restart mcp-proxy
```

The message `IP validation failed: <ip> is not a private address` means that the upstream MCP server's hostname resolved to an address outside the RFC1918 private ranges (`10.0.0.0/8`, `172.16.0.0/12`, `192.168.0.0/16`), which are the only addresses that the proxy dials by default.